On a build server, an engineer starts `/claude-api build-eval` in a headless run to measure a Claude-powered release-notes writer. A colleague had described clickable choices arriving several at once, but what appears is a single brief question about grader type.

Nothing has gone wrong. The command's interview, which produces a runnable eval of inputs, a runner and a grader, normally presents decisions through the `AskUserQuestion` tool. That tool batches up to four related questions, each with two to four options. It may not be available in headless runs, and in that case the interview falls back to one short question at a time. The engineer answers, and the next question follows, on topics such as where inputs come from, what "good" means and which guardrails matter. The two sign-offs, on the inputs and on the grading method, still require a clear yes.